The law-student plugin's `cold-start-interview` skill in anthropics/claude-for-legal tells Claude to verify legal facts the user states during setup. If an answer contains a rule citation, statute number, case name, deadline, threshold, jurisdiction or registration number, and it is something Claude can sanity-check, the check happens before the fact is written into the configuration. A conflict is raised for confirmation: "You said the threshold is X; my understanding is Y — can you confirm which goes in the profile? `[premise flagged — verify]`"